Customer reviews arrive at a camping gear shop by the thousand. Sorting them by topic should cost little, while the monthly analysis of recurring complaints should be as good as possible. Both jobs run in Java on Claude Opus 5.6, currently with identical settings.

The Claude API's effort parameter lets each job choose its own balance. The Java SDK's `OutputConfig.Effort` has five values: `LOW`, `MEDIUM`, `HIGH`, `XHIGH` and `MAX`. Pairing one of them with adaptive thinking, in which Claude decides when and how much to think, gives control over cost and quality. Adaptive thinking is the recommended mode for Claude 4.6+ models.

```java
OutputConfig.Effort level = monthlyReport
    ? OutputConfig.Effort.MAX
    : OutputConfig.Effort.LOW;

MessageCreateParams params = MessageCreateParams.builder()
    .model("claude-opus-5-6")
    .maxTokens(16000L)
    .thinking(ThinkingConfigAdaptive.builder().build())
    .outputConfig(OutputConfig.builder().effort(level).build())
    .addUserMessage(prompt)
    .build();
```

Effort always goes inside `OutputConfig`; the request builder has no `.effort()` method of its own.